**Three layers at which a checkpoint can fail**

A checkpoint of the Access Transparency log (beta, on Claude Platform) is a signed note that states the log's origin, tree size and Merkle root hash. `axt-verify`, Anthropic's verifier for the log, treats what the Compliance API serves as untrusted and tests checkpoints at three layers. A failure at any of them ends with exit status `1`.

The first layer concerns a single checkpoint. It must be a well-formed signed note, so a root hash that is not 32 bytes disqualifies it. Its origin must be yours. It also needs a valid signature from every key built into the installed release.

The second layer concerns history. The log may not shrink, and it must be able to prove that it extends the checkpoint you saved. When either condition breaks, the output carries both checkpoints and the proof, which lets the evidence stand on its own. Two signed checkpoints with one tree size and different root hashes are also a failure, and the output then carries both checkpoints.

The third layer concerns checkpoint files that you supply. A file passed with `--from` fails if its signature does not verify under the release's built-in ECDSA key. A file passed with `--from` or `--from-trusted` fails if its origin belongs to someone else.

Exit status `1` is handled as a security finding rather than a transient error. Keep the state file and the output, and report it to your Anthropic account representative or to Anthropic support at support.claude.com. One pattern calls for a check first: if every new event fails because its inclusion proof does not reproduce the signed root hash, rule out a release that cannot rebuild the log's newest leaf version.